**New here. If I create a vault, is it private to me? Can my teammates see the keys I put in?**

It isn't private to you, but teammates can't read the secrets. Vaults, the credential stores in Claude Managed Agents (beta), are scoped to the API workspace rather than to the person who created them. Anyone with a developer role or higher in that workspace can create vaults, read them, and attach them to sessions.

Reading a vault returns metadata only, because secrets are write-only: once stored, the value is not returned on a read. Keep the attach permission in mind, though. A teammate with a developer or higher role can attach your vault to a session, and the agent in that session can do whatever the stored keys allow.